**Q: What does the Employment Legal plugin for Claude actually do?**

Employment Legal is a plugin listed in the Claude marketplace, and its listing names five kinds of work. It reviews hires and terminations for risk flags specific to the jurisdiction involved. It classifies workers against the controlling state test, meaning the test that governs in the relevant state. Leave deadlines are tracked before they are missed. The plugin also runs internal investigations, and it drafts policies with state supplements in the places where the law differs. Taken together, these tasks cover hiring, termination, worker classification, leave, investigations and policy drafting.